**Voyage AI as an embeddings provider**

Voyage AI is Anthropic's recommended embeddings provider, according to a reference answer in the evaluation set of the Claude Cookbook guide "Retrieval augmented generation" (July 2, 2024). That answer also credits Voyage AI with offering customized or fine-tuned models for specific domains and for individual customers. The guide itself builds its basic retrieval augmented generation system on Voyage AI embeddings and an in-memory vector database, installing the Python `voyageai` library and requiring a Voyage AI API key alongside an Anthropic one.